# Questions About Setting Up the Claude Agent SDK Cookbook

These answers concern the `claude_agent_sdk` directory of Anthropic's claude-cookbooks repository, which holds notebooks on building agents with the Claude Agent SDK.

**What gets installed first?**
Setup begins with uv, Node and the Claude Code command-line interface (CLI), unless they are already present. This command installs uv:

```
curl -LsSf https://astral.sh/uv/install.sh | sh
```

**Is the separate Claude Code CLI install mandatory?**
Not by default. The CLI comes bundled with the `claude-agent-sdk` package, which makes the following step optional. The exception is a notebook that lists the separate CLI install in its own prerequisites.

```
npm install -g @anthropic-ai/claude-code
```

**How do the notebooks get access to the project's virtual environment?**
After `uv sync` has been run in `claude-cookbooks/claude_agent_sdk`, the environment is registered as a Jupyter kernel named `cc-sdk-tutorial`, with the display name "Python (cc-sdk-tutorial)":

```
uv run python -m ipykernel install --user --name="cc-sdk-tutorial" --display-name "Python (cc-sdk-tutorial)"
```

**Does each notebook need its own kernel?**
No. Every notebook runs on the one kernel that the uv environment provides. Other kernels work too, for notebooks whose first cell installs their own requirements.

**Can the companion agent code be used outside the notebooks?**
Yes, as an optional step. The foundations recipes come with companion directories such as `research_agent/`, `chief_of_staff_agent/` and `observability_agent/`. For those packages to resolve as imports, Python should be run from the `claude_agent_sdk/` directory.